*Swapped Claude Sonnet 5 into a review harness we tuned on an older model. Recall dipped, precision climbed. A teammate says roll back. Is he right?*

Hold off, because those numbers fit a known pattern. Recall is the share of real bugs that get reported, and precision is the share of reports that are real bugs. A code-review harness tuned for an earlier model might show lower recall at first on Claude Sonnet 5, and the likely cause is the harness, not a capability regression. Precision typically rises, while measured recall can fall even though the model's underlying ability to find bugs has improved. Check your prompt for wording like "be conservative": Claude Sonnet 5 might obey it more faithfully than earlier models and leave findings unreported.